**Usage policy in Claude voice mode**

Claude voice mode, the beta feature for speaking with Claude and hearing spoken replies, operates with full policy compliance. Anthropic's usage policy remains fully enforced during voice conversations. All of the standard systems for detecting model misuse and enforcing the policy actively monitor these interactions. This is one of the safeguards built into voice mode, alongside its preset, limited selection of voices.